**A K–2 science lesson, phase by phase**

The science reference of Anthropic's `k12-lesson-plan-creation` skill lays out kindergarten through grade 2 lessons as five timed phases.

**1. Launch Phenomenon (5–10 min).** The teacher shows or does something that students can observe, touch or watch, and does not explain it. The prompt is "What do you notice? What do you wonder?" Observations and questions are recorded, and the lesson's driving question goes up in simple language.

**2. Investigation (15–20 min).** Students explore hands-on by observing, sorting, measuring or building. Instructions are brief, visual and modeled. Students record with drawings and simple labels, not fill-in-the-blank worksheets.

**3. Sensemaking Discussion (10 min).** In a whole-class discussion, students' observations are the raw material. The teacher facilitates and records emerging ideas on the board but does not reveal the explanation, which students construct.

**4. Model/Representation (5–10 min).** Students draw a model of what they think is happening, covering what they can see and also what they can't see but infer. In classes that the skill treats as "OSE-confirmed", meaning the conversation signals use of the OpenSciEd curriculum, students update a class consensus model displayed on the wall.

**5. Exit Ticket (3–5 min).** One drawing or oral prompt closes the lesson: "Draw what you think is happening and tell me why."

Three rules, which the skill calls non-negotiables, hold across this sequence. Phenomena must be directly observable, which excludes abstract explanations and videos of distant phenomena as the primary hook. Investigation precedes explanation, so students collect data first. Models are the primary representation, and a model means a drawing that shows mechanism, not just an illustration.